**Q: All my text is marine engineering manuals. Does it matter what an embedding model was trained on, or are they interchangeable?**

It matters. When you select an embeddings provider for a Claude Platform app (Anthropic has no embedding model, so the provider is an outside one), the model's training dataset is one of the factors to weigh. Two properties count: the size of the dataset and its relevance to the domain you want to embed.

Larger or more domain-specific data generally produces better in-domain embeddings, that is, numerical representations that better capture similarity between texts in your field. For your manuals, ask each vendor how much data the model saw and how close that data is to marine engineering. The pattern holds generally and is not guaranteed for every model.